**Walkthrough: a shell function that looks up one local session**

Local sessions are conversations that users in a Claude Enterprise organization run with Claude on their own machines, for example in Claude Code or in Cowork in Claude Desktop. When you already hold a session ID, the Compliance API lets you skip the list and request that session directly. The Compliance Access Key needs the `read:compliance_user_data` scope.

```bash
lookup_session() {
  curl -sS -w '\nHTTP %{http_code}\n' \
    "https://api.anthropic.com/v1/compliance/apps/sessions/local/$1" \
    -H "x-api-key: $ANTHROPIC_COMPLIANCE_ACCESS_KEY" \
    -H "anthropic-version: 2026-10-21"
}

lookup_session clls_01HyLqMnOpQrStUvWxYzAbCd
```

**On success**, the body is the session object itself, identical in shape to an entry in the list response. No envelope wraps it, and it holds no transcript. Whatever prints this object should expect gaps. `user.email_address` is `null` once the account is deleted or the user is no longer a member of an organization the key can read, and `workspace_id` is `null` for a session that had no associated workspace. `user.id` is always present, even for a deleted account. The printer should also show an unfamiliar `product_surface` value as received and skip fields it does not know, so that newly shipped product surfaces do not break it.

**HTTP 400** is the answer to a malformed ID.

**HTTP 404** should not be reported as "no such session," because that is only one of four causes that look the same to the caller. The others are a session in an organization the key cannot read (including one under a different parent organization), a session under zero data retention, and a session whose calls have all aged past retention. A message such as "session not retrievable with this key" is accurate in all four cases.